Priyanka maintains an internal operations agent for a logistics company. Over a year it has collected a long list of abilities: shipment lookups, warehouse queries, invoice checks and more. A typical request needs two of them. She has started writing a keyword router that guesses which ones to hand over before each run, and it guesses wrong whenever someone phrases a request differently.

The Claude Agent SDK has a built-in tool for this, named `ToolSearch`. It sits in the SDK's discovery category, and its job is to find and load tools dynamically, on demand, instead of preloading all of them. A tool here is an action that Claude can request, such as reading a file or calling a service. `ToolSearch` is one of the tools that also power Claude Code, and it is included in the Agent SDK for Python and TypeScript alongside `Read`, `Grep` and `Bash`.